**Q: Will `xargs` work on the output of `ant beta:agents list`?**

Yes, once you trim the output down. On any list endpoint in the `ant` CLI, `--transform id` keeps only each item's ID, and `--raw-output` prints it without quotes. You get one bare ID on each line, which `xargs` and `head` can read as is. The CLI is designed to compose with standard shell tooling, so nothing else needs to sit in the middle of the pipeline. This example runs a follow-up command for every Claude Managed Agents agent that the list returns:

```bash
ant beta:agents list --transform id --raw-output \
  | xargs -I {} ant beta:agents:versions list --agent-id {} --format jsonl
```

Pipe into `head -1` when you need only the first ID.